The cloud administrator at a publishing house already looks after who can sign in to what in the company's AWS setup. When an editorial tools team asks to start building with Claude, her first question is practical: will she have a second set of logins, permissions and logs to learn and maintain?

On the Claude Platform on AWS, Anthropic's offering for reaching Claude Platform features through AWS, she keeps working with what she has. Authentication runs through AWS IAM, and audit logging runs through CloudTrail. Customers use their existing AWS credentials and IAM policies, so the editorial tools team signs in with credentials it already holds. Anthropic's stated result is that teams stay within the tools and permissions they already manage.